Daniel maintains a bot that answers members' questions from a climbing gym's rules, stored as several text files. He planned to split each file into pieces by hand so that answers could point to small passages, and his designer hopes to highlight just the words "closes at nine."

With plain text documents, the Claude API's citations feature removes the splitting job. Daniel provides one or multiple documents as raw text, each in a `document` block with `"citations": {"enabled": True}`, and the text is automatically chunked into sentences. Claude, on all current models including `claude-sonnet-5-5`, cites those sentences as appropriate and can cite multiple sentences together in a single citation.

The designer's wish runs into a limit, because Claude will not cite text smaller than a sentence. A citation about closing time covers at least the whole sentence containing those words, so the highlight should be designed for one sentence or more.